Keiko, a recruiter with her own Max plan, tries to add Claude to her work Google account so it can rewrite job descriptions in Google Docs. The Marketplace stops her with "This application is not allowed by your administrator", and she wonders whether she needs a different subscription.

Her plan isn't the problem: Claude for Google Workspace is available in beta for Pro, Max, Ultra, Team, and Enterprise plans. The block is a Google setting. Her Google Workspace organization blocks Marketplace apps that are not allowlisted, meaning not approved by an admin. Keiko needs to ask her Workspace admin to do one of two things: allowlist Claude so she can install it herself, or admin-install it for her. A greyed-out install button calls for the same request.